Oscar is a product marketer with a release coming up. He needs two social images in different shapes and a printable sheet for the sales team, and he expects to make three separate files and flip between them to keep the look consistent.

Claude Design lets him keep them together. He can use it in any chat with Claude, and the design opens beside the chat. A single design can hold several artboards on one canvas, an artboard being one of the individual layouts. For his launch, Oscar could ask for one design with three artboards: a LinkedIn square, a LinkedIn wide image and a US Letter one-pager for sales. He should name each artboard he needs in his message. Starting the chat in a brand project, which holds his files and instructions, gives Claude his guidelines to work from.